On a Friday evening, a cleanup job at a document-search company makes an encryption key unavailable. The key belongs with a bucket that holds retained Claude prompts and responses for end customers on Amazon Bedrock. The on-call engineer wonders whether the repair can wait until Monday.

It can't. These customers use Enterprise Frontier Safeguards (EFS), which keeps retained data in customer-controlled storage. An unavailable key or bucket has to be restored within 24 hours. Past that point, the end customers relying on that bucket and key can lose access to the models that EFS covers.

The engineer restores the key that night and adds the 24-hour limit to the runbook, along with two other routine duties for an EFS platform. One is tracking each end customer's approval status. The other is checking new end customers against Anthropic's newest eligibility list.